**An owner's tour of the switches: what responds under CMEK in Claude Enterprise**

With a customer-managed encryption key (CMEK) in place, a Claude Enterprise feature's data is encrypted with your key, the feature is turned off or changed, or its data stays under Anthropic's key. Controls behave differently across these groups.

**Controls you can use**

- *Claude Code Desktop* begins switched off. As an owner, open **Organization settings** in claude.ai, go to the **Claude Code** page (claude.ai/admin-settings/claude-code), and enable it for local sessions.
- *Claude in Chrome*, which gives Claude the use of a member's browser, is covered by your key. Find its setting at claude.ai/admin-settings/browser-extension, also under **Organization settings**.
- *Features that store data under Anthropic's key* remain available, apart from the retired standalone Claude Design app. **Settings** lets you turn some of them off.

**Features that stay off**

- *Computer access* cannot be enabled. It is the setting that lets Claude use a member's computer from chats on the web or in the mobile apps, and it doesn't govern Claude Desktop chats on that machine.
- *Code Review* won't run on pull requests.
- *Claude Security* and *Claude Code contribution metrics* from GitHub, both in beta, are off no matter how your organization is configured.

**A caution about beta features**

The last bullet doesn't generalize to every beta. Claude Science and design systems are in beta and are encrypted with your key. Still, beta and research preview features might lack CMEK coverage and can break in a CMEK organization. Anthropic's list of turned-off and changed features isn't exhaustive, so go over it with your team before setup.